Imagine a Messages API loop whose web tools set `blocked_domains` and `max_uses`. On migration, only the first of those has a place to go. Seven web search and web fetch fields are affected in total: `allowed_domains`, `blocked_domains`, `max_content_tokens` and `user_location` keep working under the same names, while `max_uses`, `citations` and `cache_control` have to be dropped. The three dropped fields are not available in Claude Managed Agents, which is in beta.